**Enabling workflows left delegation on as well**

A developer who turns on dynamic workflows for an agent in Claude Managed Agents (beta) may find that the agent can also hand tasks to subagents, although nothing in the definition asked for that. It has no advisor model, though, unless one was set. These are the defaults of the `multiagent_20261001` type: `workflows` enabled, `subagents` enabled, `advisor` disabled. To end up with workflows only, add `"subagents": {"type": "disabled"}` to the same block, as in this Python SDK argument:

```python
multiagent={
    "type": "multiagent_20261001",
    "workflows": {"type": "enabled"},
    "subagents": {"type": "disabled"},
}
```

The type isn't supported on Amazon Bedrock.